While reviewing a colleague's Claude Code skill, a technical writer named Ingrid sees shell commands embedded in the instructions and asks what Claude actually reads there: the command text or its result. The lines look like this:

```yaml
## Current State
- Branch: !`git branch --show-current`
- Status: !`git status --short`
```

This is dynamic context injection, written as an exclamation mark followed by a command in backticks. The skills reference in the claude-code-setup plugin answers her question directly: "The command output replaces the placeholder before Claude sees the skill content." The substitution happens first, so Claude reads the result and not the command. In this example, the `Branch:` line reaches Claude holding the name of the current branch, and the `Status:` line holds the output of `git status --short`.